**Q: I'm assuming the Sana from Workday connector for Claude is read-only, so it just pulls up information. Correct?**

No, it does more than read. The Sana from Workday connector lets Sana and other enabled agents use worker and organization information and then complete supported actions in Workday. Two limits apply. The information is restricted to what each person is allowed to see, so the data available depends on who is asking. The actions are the supported ones, and the capabilities available depend on the organization's entitlements and configuration. Submitting an expense is one action that the Claude marketplace listing names for employees.